Claude Platform on AWS and Claude Models on Google Cloud (Anthropic managed) each come with their own setup steps for Claude Managed Agents, the beta feature for autonomous agents. Those steps replace the getting-started setup written for the Claude API. The introductory code examples also assume the Claude API, so a developer on either cloud platform adapts them, using that platform's guidance on making requests.